**The channel lookup before adding a Claude Tag channel resource**

A channel lookup in the Claude Tag API (beta, Claude Enterprise only) tells you how to bring a Slack channel into Terraform. When the lookup doesn't return the channel, add an `anthropic_beta_claude_tag_slack_channel` resource. When it does return the channel, the channel is already set up, so either import it or write each setting that you want to keep. On a channel that is already set up, the first apply clears stored settings that `settings` leaves out. You can't restore them, and clearing them can turn Claude on or off.